One half of a checker is finished at a ski-resort app company: it shows that a single Anthropic access record sits inside a tree of hashes. The developer now needs to show that this month's tree still contains last month's, and he assumes this means finding a second standard.

Both checks are defined in one document. The Access Transparency transparency log, a beta feature that eligible customers read through the Compliance API, takes its Merkle tree, inclusion proof, and consistency proof algorithms from RFC 9162 (https://www.rfc-editor.org/rfc/rfc9162). An inclusion proof ties one event to the signed root hash of a checkpoint, the signed statement that commits to every entry so far. A consistency proof shows that a newer checkpoint extends an older one. He can call the proof endpoints, which are a convenience, or compute both proofs from the log's hash tiles, which are the primary interface.